An asset sale, merger or change of control raises a question for anyone holding a portfolio of leases: which ones require the landlord's consent? A consent sweep answers it across the portfolio and supplies the deciding clauses along with the answer. Consent sweeps are a feature of CREparser Lease Abstraction, a connector listed in the Claude marketplace that can be added to Claude.